**We hold a parent-organization key, so I passed the parent's own UUID to the Compliance API's Security posture endpoint. Why 404?**

Naming the parent organization is itself a cause of 404 `not_found_error`; pass a linked organization's `uuid` instead. Other ID problems give the same error: a value that isn't a UUID, names no organization or a deleted one, belongs under another parent, or falls outside what a single-organization key covers.

A valid ID can still return 404 when:

- the organization isn't on Claude Enterprise, or Security posture isn't available to it, as with a Claude Console organization;
- its Security posture page is turned off;
- the endpoint doesn't serve it, even though Security posture is available;
- availability couldn't be checked, in which case a later request can succeed.